To have an agent reply while its tools are still running, a developer on the Claude API or Claude Models on Google Cloud (Anthropic managed) can choose among 14 models. They are Claude Haiku 5.5; Claude Sonnet 5, Claude Sonnet 5.5, and Claude Sonnet 5.6; Claude Opus 4.8, Claude Opus 5, Claude Opus 5.5, and Claude Opus 5.6; Claude Mythos 5, Claude Mythos 5.1, and Claude Mythos 5.2; and Claude Fable 5, Claude Fable 5.1, and Claude Fable 5.2. The beta feature that all of them support is async tools in Claude Managed Agents.